**Using a page someone shared with you as input**

Someone has shared a claude.ai page that was published from a Claude Code session, and you'd like Claude to look at its contents in your own session. Claude can do so, and the complete source of the page can be saved locally as a file for Claude to open. The page is an artifact, and you hand it over by putting its URL in your prompt or by picking it in `/artifacts` to attach it.